To send everyone with a given email domain to a particular organization at sign-in in Claude for Government, a tenant administrator sets a condition and a destination. The condition is **Anyone with email domain**, selected in the **If** field, with the domain itself chosen in the second field. The destination organization goes in **Then place in**, and clicking **Add rule** adds the domain routing rule. This form is on the **Routing** step of the tenant setup wizard.